**Decision guide: vendor records and remit-to details in ap-processor**

For every bill, the ap-processor skill in Anthropic's Small Business plugin extracts the printed vendor name and its matched ledger record, invoice number, invoice date, due date (or terms when only terms appear), subtotal, tax, freight or delivery, total, PO number and line items (description, quantity, unit price, extended amount). It also extracts remit-to details, which say where payment goes, when they differ from the vendor on file. A field may be left empty but may not be invented. The vendor and remit-to fields lead to the decisions below.

**Does the printed name match a ledger record?** Matching happens before the bill is coded, and it allows for common noise. `ACME SUPPLY CO`, `Acme Supply` and `ACME SUPPLY #4412` are usually one vendor.

**A record exists, and the bill's remit-to details differ from it.** The difference is a flag for the owner, who verifies it by phone on the number already on file. It is never a reason to update the vendor record from the bill.

**No record exists.** Claude is told to propose creating one with the bill's remit-to details and to ask the owner. Before the record is created, the bank or remit-to details on this first bill are confirmed by phone, using a number the owner sources themselves and not one printed on the bill. The skill notes that a vendor created by mistake is a cleanup job for the bookkeeper later.

For both phone rules the skill cites the plugin's shared file, `../../../shared/untrusted-content.md`.